**Q: `agentpolicy stop` printed `THE STOP IS NOT RECORDED` in the claude-quickstarts `openshell-policy/` demo. Did my stop do anything?**

Partly. The sandboxes were halted, but the ledger could not be written, for example because of a full disk or permissions, so the dispatcher would serve those sessions again. Fix the disk and run the same stop once more. A recorded stop makes the dispatcher refuse every session it covers, logging `stopped (...); refusing`, and `agentpolicy status` lists the stops. To lift one, run `agentpolicy resume` with the same scope. It frees the work item the refusal left `stopping` and interrupts the session so that its next message runs. Checking the Managed Agents API for stuck work items requires API credentials, so complete `ant auth login` first.